**Our practice profile in the corporate-legal plugin already has materiality thresholds. I assume `/material-contract-schedule` uses those to decide what goes on the schedule?**

Not when they differ from the deal document. The material-contract-schedule skill in Anthropic's claude-for-legal repository does load your thresholds, but it warns that they may differ from the purchase agreement's definition and tells Claude to use the agreement's.

Three inputs are loaded in all. The first is the purchase agreement draft, which supplies the definition of "Material Contract" and the schedule format. The second is the set of materiality thresholds in this file:

```
~/.claude/plugins/config/claude-for-legal/corporate-legal/CLAUDE.md
```

The third is the contract-level diligence findings produced by the diligence-issue-extraction skill.